Porting a worker from Python to Go, an engineer at a fishing-fleet logistics company hits an object with two different IDs on it and has to decide which one identifies the job and which one the agent's conversation.

The object is a Claude Managed Agents work item, the unit that a self-hosted worker claims from its environment's queue. The top-level ID identifies the work item, while the ID nested under `data` identifies the session. The secret is the per-session credential.

| Meaning | Python | Go |
|---|---|---|
| Work ID | `work.id` | `item.ID` |
| Session ID | `work.data.id` | `item.Data.ID` |
| Work secret | `work.secret` | `item.Secret` |

Go code also reads the environment ID from `item.EnvironmentID`. In `environments.HandleItemOptions`, these values fill `WorkID`, `SessionID`, `WorkSecret` and `EnvironmentID`. The Python equivalents on `handle_item` are `work_id=`, `session_id=` and `work_secret=`. The secret should always be passed through and never logged.